An administrator reviewing a Claude Tag Bundle might want to know whether Claude can write to a connected service, such as `crm.example.com`. One field in the credential response looks like the answer but isn't. That field, `read_only`, reports only whether the Claude Tag API (beta, Claude Enterprise organizations only) can change the credential itself. When it's `true`, API updates and deletes return `400` with `credential_read_only`, and nothing about Claude's own abilities follows from the value.